**Looking up the flags for creating a message**

Someone about to send a message to the Claude API from a shell may not remember the available flags. In the `ant` CLI, the command is built by naming the resource (`messages`) and then the action (`create`), per the form `ant <resource>[:<subresource>] <action> [flags]`. Adding `--help` to that subcommand reveals its flags, and `ant --help` alone reveals every resource.

```bash
ant messages create --help
ant messages create --model claude-opus-5-6 --max-tokens 1024 ...
```